SEP-2577 (created 2026-04-14) deprecated Roots, Sampling and Logging in the Model Context Protocol (MCP) and rejected the alternative of turning them into extensions. Its reason lay in SEP-2133, the MCP extensions mechanism, which specifies that implementations must behave as if an extension is not present unless it is provided. The proposal judged that retrofitting this logic into existing SDKs, especially across multiple protocol versions, would be complex and error-prone.